**Questions and answers: custom and restricted extensions in Claude Desktop**

Desktop extensions are .mcpb packages that install local Model Context Protocol (MCP) servers in Claude Desktop.

*A colleague sent me a .mcpb file. Where do I install it?*
Go to Settings > Extensions and click "Advanced settings". In the Extension Developer section, click "Install Extension…", pick the file, and follow the prompts.

*Who decides which extensions my team can use?*
On Team and Enterprise plans, Owners and Primary Owners do. They can enable or disable public desktop extensions, using an allowlist to choose the specific ones that members may access, and they can upload custom extensions for the team to install in one click.

*Do those in-app choices always take effect?*
No. Enterprise policy controls set at the user-machine level take precedence over the in-app blocklist and allowlist. For an in-app control to work, neither `isDesktopExtensionEnabled` nor `isDesktopExtensionDirectoryEnabled` may be set to "false", so that the allowlist is able to populate the available registry.

*I built an extension and want it listed in the directory. Where does it go?*
Send it through the desktop extension submission form, which is the route for local MCP servers meant for Claude Desktop.

*Does the same form take plugins and remote connectors?*
It does not. Developers submit those two kinds through the developer portal instead.